**Q: How does Claude find out that I pushed new plugin code to GitLab? Do I have to wire something up?**

It uses a webhook on your GitLab project. For an organization plugin marketplace synced from GitLab (beta, Claude Team and Enterprise plans), leaving "Sync automatically" on means each push to the project's default branch triggers a sync. Claude sets up the webhook for you when the access token can manage webhooks, which takes the Maintainer role on the marketplace project together with either the `api` scope on a legacy token or the Webhook: Create and Delete permission on a fine-grained token. Otherwise you add the webhook by hand, one time. The setting can be switched on or off later from the marketplace's menu, and switching it on sets up the webhook the same way.